A newly hired engineering manager hears one colleague say that Google runs their Claude access and another say that Anthropic could run it instead. Both are talking about Google Cloud, and he wants to know how the two statements fit together.

There are two ways to build with Claude on Google Cloud, and their names differ only in the parentheses. In Claude Models on Google Cloud (Anthropic managed), Anthropic operates the service and acts as the data processor, the party that processes the customer's data. In Claude Models on Google Cloud (Google managed), Google is the data processor. Anthropic announced the Anthropic managed offering as generally available on October 22, 2026, and said that Claude also remains available through the Google managed offering. Each colleague was describing one of the two paths, and the label shows which company holds the data processor role.